**`ant apply`**

`ant apply` is a command of the `ant` CLI, added in version 1.30.0 on September 3, 2026, for managing Claude Platform resources as code. It reads files in your repository and creates or updates the resources they describe: agents, environments, skills, memory stores, and deployments. The workflow has three steps. Describe each resource in a file, run the command, and approve the plan it prints.

```bash
ant apply
```